`run_tests` is an example of a slow custom tool used with async tools on the Messages API (Claude Opus 4.8 and newer models). Its definition has three fields:

```json
{
  "name": "run_tests",
  "description": "Run the test suite of one package. A run takes minutes.",
  "input_schema": { "type": "object", "properties": { "package": { "type": "string" } }, "required": ["package"] }
}
```

The schema requires one string, `package`. None of the fields marks the tool as async: a call becomes async when the application first answers it with a `tool_result` whose `status` is `"running"`.